A choir director's tool transposes uploaded sheet music into new keys. It never has to look anything up online, so its developer goes hunting through the network settings for a switch that disables searching and page reading. None is there.

In Claude Managed Agents, that switch lives on the agent side. The `web_search` and `web_fetch` tools should be turned off with `enabled: false` unless a job needs the web, and this setting goes on each tool's `configs` entry in the agent toolset. The `allowed_domains` and `blocked_domains` lists sit on that same entry.

The environment's `networking` block holds different things: the policy type and, for `limited` networking, `allowed_hosts`, `allow_package_managers` and `allow_mcp_servers`. For the transposing agent, the developer sets `enabled: false` on both web tools and leaves the domain lists for some future job that requires websites.